# How Agent Proxy decides on a Claude Tag request

The Claude Tag API, in beta for Claude Enterprise organizations only, lets an admin add domain entries to a Bundle. Each entry is either an allow entry or a block entry, and it selects requests by host, port, method and path. In an environment that Anthropic hosts, Agent Proxy evaluates a request against these entries and against Bundle credentials.

Evaluation moves from the narrowest attachment to the widest:

1. Bundles on the Slack channel. This includes a Bundle that a rule in claude.ai applies in many channels.
2. Bundles on the workspace that contains the channel.
3. Bundles on your Slack defaults, which span all workspaces.
4. Bundles attached more widely still, for example to the organization.

The first level that holds a matching domain entry or credential decides, and Agent Proxy stops there. Within that level a block entry wins: the request is refused even when an allow entry or a credential beside it matches too. When the only matches are an allow entry or a credential, the request proceeds.

A request can also pass all four levels without a match, and then its host settles the outcome. If an allow entry at any of the levels restricts that host to certain methods or paths, Agent Proxy refuses the request. Entries for `*` and entries restricted only by port are not counted for this test. Every other host falls to the environment's network access setting, and the request goes out only if that setting permits it.

Three exceptions qualify the order. A request admitted by an allow entry usually still picks up a matching credential from a wider level. Read-only entries, which the API can read but not update or delete, may carry a priority that the API doesn't reveal. A channel with channel-only access can't draw on credentials from its workspace or any wider level.